**payroll-prep: review flags one at a time**

The payroll-prep skill in Anthropic's Small Business plugin tells Claude not to batch the review of flags, the anomalies found while preparing a payroll run. It treats this prompt as bad:

```
3 anomalies found. Review and confirm to proceed.
```

Each flag should instead be its own question that names the person, the day and the dollars, answered one at a time and recorded. The skill's reasoning is that a batched prompt gets a yes, while a separate question gets a real answer because the owner is thinking about one person at a time.